**Q: I've been using Claude Code in the terminal and just started with the desktop app. Can I get my command-line sessions to show up there?**

Yes. Claude Desktop v1.20186.0, released 2026-07-09, added a Troubleshooting option in Code that imports Claude Code CLI sessions into the session list. CLI means the command-line version you've been running in the terminal. The import covers sessions found on this computer, that is, the one where Claude Desktop is running. Look for it among the Troubleshooting options, run the import, and the CLI sessions it finds are added to the session list in Code.